**Why `speed: "fast"` fails on `claude-opus-4-7`**

Sending `speed: "fast"` to Claude Opus 4.6 falls back to standard speed, but sending it to `claude-opus-4-7` produces an error. Applications that need the faster option should switch to Claude Opus 4.8 or Claude Opus 5. Standard-speed use of Claude Opus 4.7 was unaffected by the change. The error dates from July 24, 2026, when Claude Opus 4.7 lost support for fast mode.